**Two descriptions compared: plain and "pushy"**

Among the uses listed for the `skill-creator` skill is optimizing a skill's description for better triggering accuracy. The skill, stored at `plugins/skill-creator/skills/skill-creator/SKILL.md` in the anthropics/claude-plugins-official repository, also creates new skills, improves existing ones, runs evals and benchmarks performance with variance analysis. To show what a better description looks like, it contrasts two versions for an illustrative dashboard skill.

*Plain:* "How to build a simple fast dashboard to display internal Anthropic data."

*Pushy:* "How to build a simple fast dashboard to display internal Anthropic data. Make sure to use this skill whenever the user mentions dashboards, data visualization, internal metrics, or wants to display any kind of company data, even if they don't explicitly ask for a 'dashboard.'"

The plain version covers only what the skill does. The second adds specific contexts for use, which skill-creator asks for because it regards the `description` field as the primary mechanism for triggering, that is, for getting Claude to use the skill. All "when to use" information goes in that field and stays out of the SKILL.md body.

The insistent tone answers a problem that skill-creator calls undertriggering. Without naming a model version, it states that Claude currently tends not to use skills when they would be useful, and it recommends descriptions that are "a little bit" pushy to counter this.

Both halves of a good description match questions from skill-creator's "Capture Intent" step. The first asks what the skill should enable Claude to do, and the second asks when it should trigger, in terms of user phrases and contexts. The remaining two questions concern the expected output format and whether to set up test cases that verify the skill works.